# How to keep a Claude Code subagent's memory useful

A subagent in Claude Code is a specialized assistant with its own context window, defined in a markdown file. Its `memory` frontmatter field gives it a directory that survives across conversations. The feature belongs to auto memory, so the field does nothing if auto memory is turned off with `autoMemoryEnabled` or `CLAUDE_CODE_DISABLE_AUTO_MEMORY`.

**1. Start with the `project` scope.** Of the three scopes (`user`, `project`, `local`), `project` is the recommended default. It stores notes in `.claude/agent-memory/<name-of-agent>/`, which makes the subagent's knowledge shareable via version control.

**2. Write standing memory instructions into the file.** With them, the subagent proactively maintains its own knowledge base:

```yaml
---
name: code-reviewer
description: Reviews code for quality and best practices
memory: project
---

Update your agent memory as you learn the team's preferences, project
constraints, and the reasons behind key decisions. This builds up
institutional knowledge across conversations. Write concise notes about
what you learned and why it matters.
```

**3. Ask it to read before it works.** Address the subagent with an @-mention and tell it to consult what it has saved:

```text
@agent-code-reviewer Review this PR, and check your memory for patterns you've seen before.
```

**4. Ask it to write in the opening prompt.** The request to update memory belongs in the same prompt that starts the task:

```text
@agent-code-reviewer Review this PR, then save what you learned to your memory.
```

Steps 3 and 4 are requests for a single task, while step 2 stays in the subagent's definition from one conversation to the next.